An engineer at a robotics startup points an agent at a firmware repository on the company's second Git host and gets a `400`. The message says the URL must be on `github.com`. This is confusing, because the team's self-hosted Claude Managed Agents server already works with its first in-house host, and nobody wants to move the code.

No migration is needed. The server returns this `400` for any repository URL whose host is missing from `git.allowed_hostnames`, the setting that lists permitted Git hosts. The text names `github.com` even when the list contains other hosts, so read it as "this host isn't listed."

The fix is to add the exact hostname, with its port if that isn't 443:

```yaml
git:
  allowed_hostnames:
    - git.example.com
    - firmware.git.example.com
```

The second line is necessary because an entry doesn't cover its subdomains. Restart the servers afterward.